A question that Claude wants Wolfram Alpha to compute travels inside a URL, so it is URL-encoded before being sent. The destination is `https://www.wolframalpha.com/api/v1/llm-api`, reached through `requests.get` with a timeout of 30 and two query parameters: `input` for the encoded question and `appid` for the developer's Wolfram Alpha App ID. In the Claude Cookbook's Python Wolfram Alpha recipe of April 3, 2024, this work lives in a helper called `wolfram_alpha_query`.

```python
encoded_query = urllib.parse.quote(query)
response = requests.get(
    f"https://www.wolframalpha.com/api/v1/llm-api?input={encoded_query}&appid={WOLFRAM_APP_ID}",
    timeout=30,
)
```